# How to launch the MCP Inspector web client from a script

These steps give the web client of the MCP (Model Context Protocol) Inspector a repeatable launch.

**1. Choose where servers come from.** Pass `--catalog ./mcp.json` to load a catalog file, pass a command such as `node build/index.js` for one ad-hoc stdio server, or pass nothing and add servers in the UI.

**2. Pin the session token.** The backend's `/api/*` routes require a token that is normally per-launch. Setting `MCP_INSPECTOR_API_TOKEN` fixes it to a value your script knows.

```bash
export MCP_INSPECTOR_API_TOKEN="$MY_TOKEN"
npx @modelcontextprotocol/inspector --catalog ./mcp.json
```

`DANGEROUSLY_OMIT_AUTH=true` turns the check off completely. Reserve it for a machine where nothing else can reach the port.

**3. Open the URL that the launcher prints.** The browser app looks for the token in this order:

1. `window.__INSPECTOR_API_TOKEN__`, which is injected into `index.html` each time the page loads and keeps bookmarks and bare-URL reloads working.
2. The `?MCP_INSPECTOR_API_TOKEN=...` query string, the form the printed URL carries.
3. `sessionStorage`, the last fallback.

**4. Add `--dev` only when changing the Inspector itself.** The flag exists for web mode alone and runs the Vite dev server in place of the pre-built bundle.

```bash
mcp-inspector --web --dev
```

Without it, `--web` serves a built bundle. The published package always includes that bundle. A fresh source checkout has none, so the runner builds it on demand during the first launch.